**Questions and answers: OpenTelemetry options in the Anthropic Java SDK**

*Which imports do the tracing options need?*

Three classes live in `com.anthropic.core.opentelemetry`: `OpenTelemetryOptions`, `OpenTelemetryContentMode` and `OpenTelemetryRequestOptions`. The general per-call class `RequestOptions` sits one level up, in `com.anthropic.core`.

*Does every client pick up the OpenTelemetry environment variables?*

No. Only a client built with `fromEnv()` reads them. A client whose builder never calls `fromEnv()` does not consult those variables.

*What happens when a JVM system property and an environment variable disagree?*

The system property wins. The Anthropic Java SDK gives `anthropic.openTelemetry`, `anthropic.openTelemetryTracesContentMode` and `anthropic.openTelemetryTracesMaxContentBytes` precedence over the environment.

*Can a single client opt out of tracing?*

Yes. The builder's `openTelemetry` method accepts `false`:

```java
var quietClient = AnthropicOkHttpClient.builder().fromEnv().openTelemetry(false).build();
```

*Where does a conversation ID go?*

It goes in the request options of an individual call. Wrap the ID in `OpenTelemetryRequestOptions`, put that inside `RequestOptions`, and pass the result as the second argument to `create`, after `params`, the message parameters:

```java
import com.anthropic.core.RequestOptions;
import com.anthropic.core.opentelemetry.OpenTelemetryRequestOptions;

var message = client.messages().create(params, RequestOptions.builder()
    .openTelemetry(OpenTelemetryRequestOptions.builder().conversationId("conv_42").build())
    .build());
```